A fiction drafting app built on a Claude 4.5 model sometimes loses its connection mid-chapter. The developer wants the chapter to pick up at the broken sentence.

For Claude 4.5 and earlier models, Messages API stream recovery takes three steps. First, save all content received before the error. Second, create a new request that includes the partial response as the beginning of a new assistant message. Third, stream the remainder. In the Python SDK, with `partial_text` holding the saved text:

```python
with client.messages.stream(
    model="claude-opus-4-5-20251101",
    max_tokens=1024,
    messages=[
        {"role": "user", "content": "Write chapter three."},
        {"role": "assistant", "content": partial_text},
    ],
) as stream:
    for text in stream.text_stream:
        print(text, end="", flush=True)
```

Claude 4.6 and later models change the second step: the partial response goes in a user message with an instruction to continue. A stream using structured outputs or strict tools is not continued; discard it and resend the request.